**Q: What kinds of iOS apps does the Zoom plugin for Claude sketch out for the Video SDK? I'm new to it and want a quick list.**

The partner-built Zoom plugin, kept in Anthropic's knowledge-work-plugins GitHub repository, has a `video-sdk` skill with a page titled "iOS High-Level Scenarios." That page lists five use cases for Zoom Video SDK apps on iOS:

1. Concierge mobile sessions
2. Premium creator rooms
3. Mobile field diagnostics
4. iOS-first support escalation
5. Training cohorts

Each scenario gets two short bullet points describing its features and design concerns. The file is `partner-built/zoom-plugin/skills/video-sdk/ios/scenarios/high-level-scenarios.md`. The plugin as a whole is a Claude plugin for planning, building and debugging Zoom integrations.